**Hi! I've only ever sent single messages to Claude. Could someone show me the simplest curl command that submits a batch, so I can try it from my terminal?**

On the Claude API, you post a `requests` array to `/v1/messages/batches`. This command creates a Message Batch that holds one request for `claude-opus-5-5`:

```bash
curl https://api.anthropic.com/v1/messages/batches \
    -H 'Content-Type: application/json' \
    -H 'anthropic-version: 2026-10-21' \
    -H "Authorization: Bearer $ANTHROPIC_API_KEY" \
    -d '{
          "requests": [
            {
              "custom_id": "my-custom-id-1",
              "params": {
                "max_tokens": 1024,
                "messages": [
                  {
                    "content": "Hello, world",
                    "role": "user"
                  }
                ],
                "model": "claude-opus-5-5"
              }
            }
          ]
        }'
```

Set `ANTHROPIC_API_KEY` in your shell first; it's sent as a bearer token. The `custom_id` is an ID you choose, unique within the batch, and you use it to match results to requests. Processing begins immediately and can take up to 24 hours.